After several rewritten prompts, a restaurant owner still can't get Claude to reproduce the food cost analysis he did by hand last spring. He wonders whether the whole exercise was wasted.

It wasn't, because he has reached one of the two outcomes of the delegation diligence loop. This method, taught in Claude Academy's Claude 101 course, tests AI on past data where you already know the right answers, and it ends in one of two ways. If you validate that the AI produces correct results, you have an approach that you can confidently use on new data. If you can't get there after several refinements, you have learned that the task is one you shouldn't delegate to AI.

The owner keeps the food cost analysis for himself. Had the results matched his own, he could have used the same tested approach on this season's numbers.